During the sale of a family business, an accountant has two recurring jobs in the Ideals data room: handling questions and keeping track of what has happened in the project. He wonders whether either can be done from Claude. The Ideals plugin for Claude lists tools for both. Its question tools are ask_question and answer_question. Its activity log tools are get_activity_logs and export_activity_logs, whose names point to retrieving the logs and exporting them. Tracking project activity is one of the tasks that the plugin's marketplace listing says users can carry out through natural conversation, alongside building project structures, managing users, and searching and summarising documents. The accountant can find the plugin at claude.com/marketplace/plugins/vdr-ideals, where the page offers an "Add to Claude" link.